Leon is writing an oral history of his town's fishing fleet. He has hours of interviews saved as audio files, plus a few voice notes he recorded on the pier, and he needs all of it in writing so that he can quote people accurately.

The transcribe-video skill in the VideoDB plugin, available in the Claude marketplace, turns a video or audio file into text. Despite its name, it accepts audio as well as video. Its description lists the kinds of material it is meant for: a YouTube video, podcast, interview, lecture, meeting or call recording, voice note, or the user's own file.

Leon's interviews and voice notes both appear on that list. The skill is meant for use when someone wants a transcript, so Leon can ask for the text of each recording in turn.